One host serves both the reporting API and the admin API at a logistics firm, and an analyst wants Claude Tag to attach a stored secret only to reporting calls. Limiting by host cannot separate the two. The `path_prefixes` parameter of the Claude API's beta Update Bundle Credential endpoint (`POST /v1/organizations/claude_tag/bundles/{bundle_id}/credentials/{credential_id}`) can, because it lists the starts of the paths to which a Bundle's credential is sent:

```json
{
  "path_prefixes": ["/reports/", "/exports/"]
}
```

The value is the whole list, so every prefix that should remain must appear in it. It holds up to 8 entries of up to 128 bytes, each starting with `/`. Null or an empty list allows every path, so clearing the list widens the match. An update that lets the credential match requests it did not match before must include the secret.